# Worked Example: A Weekday Morning Deployment in Claude Managed Agents

A founder has an agent and an environment in Claude Managed Agents and wants the agent to start work at 7:00 every weekday, Berlin time. Scheduled deployments, launched around June 2026, handle this natively. A deployment starts sessions on its own on a recurring cron schedule, so no external scheduler is involved.

**The request.** The call is `POST /v1/deployments`, with these fields:

- `name`
- `agent`, given as an id or pinned
- `environment_id`
- `initial_events`, the events that begin each run's work
- `schedule`

The `initial_events` list must contain at least one `user.message` or `user.define_outcome`. It may also contain a `system.message`, which a session's own `initial_events` do not accept.

**The schedule.** Expressions are standard 5-field POSIX cron in the order `min hour dom month dow`, with minute granularity. The `timezone` is an IANA id.

```
schedule:{type:"cron", expression:"0 7 * * 1-5", timezone:"Europe/Berlin"}
```

**The response.** The new deployment has an ID starting with `depl_`, and `schedule.upcoming_runs_at` lists the next fire times, which lets the founder confirm the expression was read as intended.

**Daylight saving time.** The schedule follows the wall clock, meaning literal local time. A time that does not exist on the spring-forward day is skipped, and a time that repeats on the fall-back day fires twice. The 7:00 slot sits outside the 1–3 AM window to avoid. For a job where a skipped or doubled run matters, the alternative is UTC.

This deployment counts toward a limit of 1,000 per organization, and support can be contacted for more.